**Clinical Trial Forecast: uncitable facts are excluded**

The Clinical Trial Forecast skill, in Anthropic's anthropics/life-sciences repository, produces a probability of success, a cited report and a simulation model for a registered trial. Its file reference/sources.md states a strict rule on evidence: "A fact with no source you can cite does not go in." The rule accompanies the requirement that every fact be cited inline by NCT id, PubMed id, DOI or URL.